**Q: A review bot flagged a missing runtime type check in my anthropic-sdk-rust PR. Add it?**

Not on that basis. The repository's CLAUDE.md says "Parse, don't validate": check a type at runtime only where the code can't go on without knowing it, such as an error code that must be a string to dispatch on. The PR description must name the real input that reaches the check and whether the rest of the SDK checks that value. Being more idiomatic, more robust or a bot's finding isn't a reason.

The rule doesn't cover a `null` check on an optional value, a value deciding a security or permission question, a tool runner parsing a model's tool input into the tool's declared type, or reading into an error body that may not be an object where that read would otherwise throw.